One catch block handles every failure in a language-school scheduling assistant: log it, then try again. As a result the assistant repeats requests that the API rejected outright, and the developer wants to separate these from passing glitches.

For a streaming tool runner in the TypeScript SDK (`client.beta.messages.toolRunner` with `stream: true`), the error class makes the distinction. Tool-input JSON that cannot be parsed and a connection dropped mid-stream both throw errors that are not `Anthropic.APIError`. Those two cases call for re-issuing the turn. Errors that are `instanceof Anthropic.APIError` are rethrown.

```typescript
for (let attempt = 0; ; attempt++) {
  try {
    for await (const messageStream of runner) {
      await messageStream.finalMessage();
      attempt = 0;
    }
    break;
  } catch (err) {
    if (err instanceof Anthropic.APIError || attempt >= 2) throw err;
    runner = client.beta.messages.toolRunner({ ...runner.params });
  }
}
```

The `attempt` counter caps consecutive failures, and the retry uses a new runner because a consumed one cannot be iterated again.